**`managedSourcesBehavior: "merge"`**

`managedSourcesBehavior: "merge"` was changed in Claude Code 2.1.257 for two sandbox settings, `sandbox.credentials.awsPairs` and `sandbox.ripgrep`. Each of them is now taken whole from the highest managed source that sets it. Earlier versions combined the values from the different managed settings sources.

```
managedSourcesBehavior: "merge"
```